Pull requests (PRs) at Anthropic changed shape over time, Sachin Malhotra reported in his September 14, 2026 article on the company's test impact analysis service. He attributed the change to Claude's preference there for smaller, more granular PRs, and said it translated into more CI jobs in a given day. Malhotra called this "another good reason not to run every test against every PR." Anthropic's service instead selects which tests run on each change.